**`chunk_by_sentence`: sentence-based chunking in Python**

`chunk_by_sentence` is a Python function for sentence-based chunking in a RAG (Retrieval Augmented Generation) pipeline built with the Claude API. It splits text into individual sentences with a regular expression, then groups them into chunks with optional overlap. `max_sentences_per_chunk` defaults to 5 and `overlap_sentences` defaults to 1.

```python
import re

def chunk_by_sentence(text, max_sentences_per_chunk=5, overlap_sentences=1):
    sentences = re.split(r"(?<=[.!?])\s+", text)
    chunks = []
    start_idx = 0
    while start_idx < len(sentences):
        end_idx = min(start_idx + max_sentences_per_chunk, len(sentences))
        current_chunk = sentences[start_idx:end_idx]
        chunks.append(" ".join(current_chunk))
        start_idx += max_sentences_per_chunk - overlap_sentences
        if start_idx < 0:
            start_idx = 0
    return chunks
```